An appliance-manual archive has packaged instructions that help Claude pull text from PDFs. Its developer needs a tidy way to record what a good result looks like.

Anthropic's sample evaluation for an Agent Skill on Claude Platform offers a shape to copy:

```json
{
  "skills": ["pdf-processing"],
  "query": "Extract all text from this PDF file and save it to output.txt",
  "files": ["test-files/document.pdf"],
  "expected_behavior": [
    "Successfully reads the PDF file using an appropriate PDF processing library or command-line tool",
    "Extracts text content from all pages in the document without missing any pages",
    "Saves the extracted text to a file named output.txt in a clear, readable format"
  ]
}
```

The Skill under test is named in `skills`, the task is in `query`, and the inputs are listed in `files`. The `expected_behavior` array serves as a simple rubric. No built-in way to run such evaluations currently exists, so the developer can create an evaluation system that reads these records and checks the results.